Scripting the setup of Enterprise Frontier Safeguards (beta) customer-owned storage on Google Cloud Storage includes telling Anthropic the project number, bucket name and region you'll use. In Python, those values go into `provider_config` beside a display name, and the result exposes `storage.id` and `storage.status.type`. The Admin API method that accepts them is `create` on `client.beta.organization.external_storage`:

```python
client = anthropic.Anthropic()

storage = client.beta.organization.external_storage.create(
    display_name="Claude retention",
    provider_config={
        "type": "gcp",
        "project_number": "123456789012",
        "bucket_name": "acme-claude-retention",
        "region": "us-east5",
    },
)

print(storage.id, storage.status.type)
```